Information that used to sit siloed in separate systems became easy to surface at the venture fund Airtree, and Partner Jackie Vullinghs named that as the origin of the firm's biggest wins. The systems were nine everyday tools: Notion, Slack, Google Drive, Affinity, Gmail, Granola, Harmonic, Canva and Webflow. Together they make up most of what the team depends on daily, and Airtree linked each of them to Claude Cowork.